**`CLAUDE_CODE_SHOW_HIDDEN_CHARACTERS`**

`CLAUDE_CODE_SHOW_HIDDEN_CHARACTERS` controls whether Claude Code shows invisible characters as `U+` codes. Version 2.1.361, released January 6, 2027, extended that display to Bedrock, Vertex AI, Foundry and gateways. A user on one of those who does not want the codes shown turns the display off by setting:

```
CLAUDE_CODE_SHOW_HIDDEN_CHARACTERS=0
```